"Your calendar stores these as Eastern but is labelled Pacific — I've read them as 8:00am Portland time. Worth a look." A message like this lets an owner check conflicting time-zone signals in seconds, whereas an unspoken guess can cost a meeting. It is the model response in `shared/chain-seams.md`, part of Anthropic's Small Business plugin, which also tells Claude to show times in the owner's zone, with the zone printed, for anything outward-facing or any meeting that has attendees.